Late on a Friday, Lars sees his role-change job at a retail company fail with HTTP status 403. His log records only the status number, and he wants his error handling to say more than that.

The job calls the Claude API's Update User endpoint, `POST /v1/organizations/users/{user_id}`. This endpoint can return the error code `sandbox_egress_restricted`, which comes with HTTP status 403. The code appears in the response body as the value of `error.details.error_code`, so Lars has to parse the body to see it.

He updates the job to read `error.details.error_code` on failure and to write that value to the log next to the status. He also keeps a fallback branch for everything else, because Update User, like any method of the Claude API, can return the API's general HTTP errors as well as `sandbox_egress_restricted`.